**Lost WSL sessions or shell network access after a first device profile**

If WSL (Windows Subsystem for Linux) sessions stop working in Claude Desktop, or Code's shell commands on macOS or Linux lose network access, the cause can be the computer's first device profile. Any first profile blocks WSL sessions. The network cutoff happens only where settings were made in Setup, and setting `coworkEgressAllowedHosts` in Setup ends it. The notes for v5.1231.0, released 2026-11-10, gave this warning for administrators about to deploy the then-new announcement key, `organizationAnnouncement`, in a profile.